`useExternalStoreRuntime` and `useRemoteThreadListRuntime` are the two assistant-ui runtimes used in Anthropic's assistant-ui Managed Agents quickstart (claude-quickstarts, `managed-agents/assistant-ui`). The first takes the folded message array, which the app's reducer builds from a session's event log. The second takes the list of Claude Managed Agents sessions and presents it as the sidebar. No database exists anywhere in the app, since the sessions already act as one.